`deny` in the `evaluated_permission` field tells an application not to run a custom tool call in Claude Managed Agents (beta). Custom tools execute in your own code, so your application is responsible for skipping the call. The agent learns about the outcome through a tool result saying that the call was denied. A `user.tool_confirmation` event cannot override the denial, because the API rejects confirmations for calls that are not `ask` with a 400 error.